**`"global"`: the recommended region value for Google-managed Claude**

`"global"` is the region value that selects the global endpoint of Claude Models on Google Cloud (Google managed), hosted at `aiplatform.googleapis.com`. This endpoint type is the recommended one. It routes each request to any region with available capacity, so it suits developers who want maximum availability and whose data residency is flexible. On Claude 4.5 and later models, multi-region and regional endpoints cost 10 percent more than this one. In the Python SDK:

```python
from anthropic import AnthropicVertex

client = AnthropicVertex(project_id="MY_PROJECT_ID", region="global")
```